Managing similar lawsuits in Los Angeles and Manhattan, a retailer's counsel hopes one list of required proof will work for both courts. The `/claim-chart` skill in Anthropic's claude-for-legal repository doesn't assume so. It asks for jurisdiction and forum, meaning state and court, and tells Claude to flag which authority controls, because the governing rules vary.

For civil element charts, pattern jury instructions differ: California has CACI, New York has NYPJI, the federal circuits have their own pattern charges, and there are state-specific variations. The retailer's two cases may therefore draw on different instructions.

Patent claim charts face the same issue through Patent Local Rules, which according to the skill vary among N.D. Cal., E.D. Tex., D. Del., the ITC and the PTAB.